**Q: Fastest way to get the computer-use-best-practices demo running?**

There are two quick routes for the computer-use-best-practices quickstart in anthropics/claude-quickstarts. If you use Claude Code, open the quickstart's folder in it and run `/first-run` for a guided walkthrough. Otherwise, run three commands:

```bash
python -m pip install -r requirements.txt && python -m playwright install chromium
echo "ANTHROPIC_API_KEY=<YOUR API KEY HERE>" > .env
python -m computer_use "open TextEdit and type hello world"
```

The first line installs the dependencies and Chromium, the second writes your API key to `.env`, and the third starts the agent. That TextEdit task moves your real mouse and keyboard. The README strongly discourages running the agent outside a virtual machine and says to use a disposable macOS VM. Python 3.11 or later is required.